**Does a label rule need the uploaded file? (Inference hooks file checks, beta)**

No file content is needed to allow or deny an upload by its Microsoft Purview labels. Anthropic's label report is independent of whether the file itself is included in the request to the AI security server, the service a Claude Enterprise organization runs for Inference hooks. When the file is left out, the server applies its own policy to whatever else the request, called a file frame, contains. The report is the `sensitivity_labels` object, and a frame lacking the file is marked by `content.type` `not_sent`.